The `/ip-legal:clearance` skill, a trademark triage in Anthropic's claude-for-legal repository, has Claude record a status for each similar mark it lists. Four values are given: registered, pending, abandoned and cancelled. The skill adds a note about dead marks. In its words, "a dead mark is not a bar but can be relevant to fame and to a predecessor's rights," so an abandoned or cancelled mark is still captured along with its status.